# Flashcards: Claude in Microsoft Foundry, from identifiers to retention procedures

Each card concerns calls to Claude made through Microsoft Foundry.

**Front:** Who gives Anthropic the identifiers of the caller's Azure account, and how often?
**Back:** Microsoft does, on each Foundry call.

**Front:** Name three of those identifiers.
**Back:** The tenant, the subscription, and the Foundry resource the call was sent to.

**Front:** A Claude Console organization has zero data retention (ZDR). Does it reach the same company's Foundry traffic?
**Back:** No. Console data retention settings, ZDR of any kind included, do not apply to Foundry calls.

**Front:** One Azure subscription has ZDR. What does a second subscription get from it?
**Back:** Nothing. ZDR does not carry over between Azure subscriptions.

**Front:** Covered Models require 30-day data retention unless the customer qualifies for zero data retention. Which instructions explain how to use them on Foundry with 30-day retention?
**Back:** The support article "Data retention practices for Covered Models" (https://support.claude.com/en/articles/15425996-data-retention-practices-for-covered-models). The Claude Console steps are the wrong ones here.

**Front:** HIPAA readiness is the arrangement for organizations that handle protected health information. One of its conditions is the HIPAA configuration on the Azure subscription. Who takes that request?
**Back:** The Anthropic account team.

**Front:** Which document lists the requirements and covered features for HIPAA readiness?
**Back:** The HIPAA Implementation Guide, at https://trust.anthropic.com/resources.